**A pairing session: wiring Voyage AI into a TypeScript service**

Mira was adding retrieval to a TypeScript service that calls Claude, and she asked Tomás where the embeddings, the vectors that represent text for semantic search, should come from.

"Not from Anthropic, which has no embedding model," he said. "We use Voyage AI by MongoDB, and the key comes from MongoDB Atlas. Sign up or log in, open the project, and pick **AI Model APIs** from the navigation bar. Then click **Create model API key**, name the key, and click **Create**."

She exported the key as `VOYAGE_API_KEY`. Tomás suggested testing it from the terminal before touching the service, with a request to the Atlas Embedding and Reranking API:

```bash
curl https://ai.mongodb.com/v1/embeddings \
  -H "Content-Type: application/json" \
  -H "Authorization: Bearer $VOYAGE_API_KEY" \
  -d '{
    "input": ["Sample text 1", "Sample text 2"],
    "model": "voyage-4",
    "input_type": "document"
  }'
```

"Two headers," Mira noted. "One declares JSON, and the other sends the key as a bearer token. Is the host always `ai.mongodb.com`?"

"It is for model API keys from Atlas, with one exception. A key scoped to a geography uses that geography's endpoint, so check which kind you created."

Hers was not scoped, so the command stayed as written. Next she asked whether the service had to build these requests by hand.

"It doesn't, because Voyage AI has an official TypeScript client," Tomás said. "Your key came from Atlas, so set the client's `environment` option to `https://ai.mongodb.com/v1`. MongoDB's documentation covers that option in its TypeScript client entry."